To get finished knitting patterns out of an agent, a craft marketplace's developer has it print each whole document in its reply and then cuts the text apart with string parsing. The parsing breaks whenever the reply is worded differently.

Claude Managed Agents has a directory for this: files the agent writes to `/mnt/session/outputs/` during a session can afterwards be listed and downloaded. The developer tells the agent to save patterns there, then lists files scoped to that session. In the Python SDK, `scope_id` takes the session's ID and `betas` carries the beta name:

```python
files = client.beta.files.list(
    scope_id=session.id,
    betas=["managed-agents-2026-04-01"],
)
```

The entries are in `files.data`. They include any files mounted as input too, so only those whose `downloadable` is true get fetched. An empty list just after `session.status_idle` can be an indexing lag of about 1 to 3 seconds; one or two retries cover it.